**An old repo of mine still has `anthropics/claude-code-action@beta` in its workflow. Should I touch it, and where would I begin?**

Update it to v1. Start with the `uses` line, where `@beta` becomes `@v1`:

```yaml
# before
- uses: anthropics/claude-code-action@beta
# after
- uses: anthropics/claude-code-action@v1
```

That edit is only the first of four in the Claude Code GitHub Action upgrade. After it, remove the `mode` input, replace `direct_prompt` with `prompt`, and move CLI options such as `max_turns` and `model` into `claude_args`. The migration guide at `docs/migration-guide.md` in the `anthropics/claude-code-action` repository has the full input mapping along with before-and-after examples.